An administrator at a media company is told to switch off MCP in Claude Code completely. He deploys `managed-mcp.json`, the system file that controls MCP servers, with nothing in it:

```json
{
  "mcpServers": {}
}
```

A developer then mentions that the company search server is still available. The administrator suspects a failed deployment, but the file is working as designed. Months earlier, a colleague listed that server under `managedMcpServers`, the managed setting that provides remote servers to every user.

Servers provided through `managedMcpServers` still load under an empty map, and so does anything else allowed alongside the managed set, such as claude.ai connectors enabled by `allowAllClaudeAiMcps` or Claude in Chrome enabled by `allowClaudeInChromeWithManagedMcp`. An administrator who wants MCP disabled entirely should leave those keys unset, so he removes them from the managed settings.